**I assumed I could call the Flutter Video SDK skill in the Zoom plugin myself, like any other command. Is that right?**

No. In the partner-built Zoom plugin for Claude (repository anthropics/knowledge-work-plugins), the `zoom-video-sdk-flutter` skill is marked as not user-invocable. It declares six trigger phrases. These are the relevant front matter lines:

```yaml
user-invocable: false
triggers:
  - video sdk flutter
  - zoom flutter video sdk
  - flutter video session
  - flutter_zoom_videosdk
  - zoom custom video flutter
  - flutter live transcription zoom
```

One trigger is the package name `flutter_zoom_videosdk` itself, and the last concerns live transcription.